`anthropic-beta: managed-agents-2026-04-01` is the beta header for Claude Managed Agents, and it is one of four headers on a raw HTTP request that creates an agent with a tool configuration. The others are `Content-Type: application/json`, `x-api-key: $ANTHROPIC_API_KEY` and `anthropic-version: 2026-10-21`. The method is `POST` and the URL is `https://api.anthropic.com/v1/agents`. In cURL:

```bash
curl -X POST https://api.anthropic.com/v1/agents \
  -H "Content-Type: application/json" \
  -H "x-api-key: $ANTHROPIC_API_KEY" \
  -H "anthropic-version: 2026-10-21" \
  -H "anthropic-beta: managed-agents-2026-04-01" \
  -d '{
    "name": "Restricted Agent",
    "model": "claude-opus-5-6",
    "tools": [
      {
        "type": "agent_toolset_20260401",
        "default_config": { "enabled": true },
        "configs": [
          { "name": "bash", "enabled": false },
          { "name": "web_fetch", "enabled": false },
          { "name": "web_search", "enabled": false }
        ]
      }
    ]
  }'
```